**Testing a coding model on private code: the JetBrains approach**

A public benchmark score does not guarantee that a model will perform on real work. Vladislav Tankov, CTO at JetBrains, made this point in an interview that Anthropic published on August 13, 2026, observing that some models are tuned to score well on public benchmarks yet fall down on actual tasks. JetBrains answers the problem with a big evaluation pipeline built on large eval sets (collections of test tasks) over private repositories, its own monorepo included. Whether a model lives up to its scores, Tankov said, is a lot easier to check against a private repository.

The company does not rank models on a single scale. It maintains leaderboards for best quality, for best cost per task and for fastest model. Cost per task differs from price per token: Tankov said Claude Fable 5 is more expensive per token, yet in some cases costs less per task, particularly on more complicated, long-running work.

Quality also has more than one meaning. Code can run and still give wrong answers, and Tankov called that the most expensive kind of failure to catch. On this measure he reported that when code written by Claude Fable 5 ran, it passed JetBrains's tests far more often than code from either Opus model in the comparison. He described its answers as more trustworthy for that reason.

These practices come from a company with long exposure to the technology. Tankov, a 10-year JetBrains veteran when he spoke, said the firm was one of the very first customers of LLM providers, and that within the previous year its internal skeptics had all changed their minds as the company came to see that AI is here to stay.